January 2026 is the point up to which Claude Mythos 5 has its most extensive and dependable knowledge. The same month appears twice in the model's specifications, because it is also the training data cutoff of Claude Mythos 5. Anthropic's name for the first of these dates, marking where knowledge is fullest and most reliable, is the reliable knowledge cutoff.